**How do I make Claude Tag stop replying to every escalation and only answer when tagged?**

Turn off the Respond automatically setting for the channel. While it is off, an escalation reaches Claude Tag only when someone tags Claude in that escalation's thread, so untagged escalations won't be triaged or given a severity and an owner by Claude. The change quiets the whole channel, and it lasts until the setting is switched on again. Anyone in the channel can turn Respond automatically back on, at which point Claude Tag can go back to handling escalations without being tagged.